Reporters using a newsroom research tool ask Claude to merge election tallies into one working file, then follow up with "now sort it by district." On the follow-up, the file is nowhere to be found, and the developer has been resending all the raw tallies as a stopgap.

The file vanished from view because the Claude API's code execution tool starts each request in a new container (the sandbox where commands run and files live) unless it is told otherwise. The second request simply landed in a different container.

To continue where the first request stopped, the app reads the `container` object at the top level of that earlier response and stores its `id` with the conversation. It then passes that container ID back in the next request, which runs in the same container and finds the merged file there. A request sent without an ID gets a fresh container again.